# Which instructions win in PR Steward

PR Steward, the agent that works on the GitHub pull requests you open, gets direction from three places: your PR Steward settings in **Settings > Code** on claude.ai, the repository's `.claude/skills/steward/SKILL.md` file, and your comments on the pull request. They can disagree, and PR Steward settles three questions separately.

**Does it start?** The option that you select in your settings (**Off**, **Only when tagged**, **Act on its own**, or **Customize**) and the **Include your draft PRs** toggle are checked first, before PR Steward reads any instructions.

**What does it do once started?** Where your own settings and the repository's `.claude/skills/steward/SKILL.md` disagree, the file applies. Comments that you post on a pull request override your own settings on that pull request. A comment that asks PR Steward to stop or hold off reaches further, because it also overrides the repository's file.

**Is it muted?** A muted PR Steward keeps working but skips most comments that only report progress. If your **Mute Steward's progress comments** switch is on at the time PR Steward starts on a pull request, it stays muted after you comment `@claude steward unmute`.

The repository file has other readers. In Claude Code, the `/ship` and `/steward` commands read the same `.claude/skills/steward/SKILL.md`. During a watch, Claude follows the copy of that file in your checkout.